**Q: What kinds of failures can a Managed Agents session on Amazon Bedrock report while it's running? I'm writing the error handler.**

Problems during session execution arrive as `session.error` events in the beta API. The event's `error` field is one of 14 variants. Among them are these:

- `BetaManagedAgentsModelOverloadedErrorObject`: the model is overloaded, emitted after automatic retries are exhausted.
- `BetaManagedAgentsModelRateLimitedErrorObject`: the model request was rate-limited.
- `BetaManagedAgentsModelRequestFailedErrorObject`: a model request failed for a reason other than overload or rate-limiting.
- `BetaManagedAgentsMCPConnectionFailedErrorObject`: connecting to an MCP server failed.
- `BetaManagedAgentsMCPAuthenticationFailedErrorObject`: authenticating to an MCP server failed.
- `BetaManagedAgentsToolUseLimitReachedErrorObject`: the turn stopped at a limit on tool use.

List a session's errors with this request:

```http
GET /anthropic/v1/sessions/{session_id}/events?types[]=session.error
```